**Run events and where they arrive**

Run events report on a workflow run, the background execution of a multi-agent program in Claude Managed Agents (beta). They are delivered on the event stream of the session. A closer view comes from session threads: each agent in the run works in one, each thread has an event stream of its own, and threads can be listed, read and streamed. Workflow runs come with the `multiagent_20261001` type, which can't be set on Amazon Bedrock.